**Same PDF, two delivery routes**

A PDF can reach Claude inline in a Messages API request or as a previously uploaded file, and the route changes its status. Sent inline, it falls under PDF support, which qualifies for zero data retention (ZDR) and HIPAA readiness. Uploaded first, it persists until explicit deletion or a configured expiration, and neither arrangement covers the storage. HIPAA eligibility for PDFs doesn't extend to that second route, which is the Files API (`/v1/files`).